Accountability, and the ability to improve defenses over time, depend on logging, tracing and reviewing what defensive agents do, just as for any other agent. Alongside that monitoring sit three safeguards: verified integrity, limited blast radius and clear escalation paths. The reason given for them is that automated defense can have a significant blast radius and deserves no more blind trust than other autonomous systems. Anthropic's Zero Trust for AI agents guide makes this case about Agentic SOAR, its term for Security Orchestration, Automation, and Response with adaptive capabilities.